**Q: My understanding is that geographic limits on a subpoena are the same whether it calls for trial testimony, documents or a deposition. Does the subpoena-triage skill apply one limit?**

It does not. The subpoena-triage skill in Anthropic's litigation-legal plugin says place-of-compliance limits differ for trial, document and deposition subpoenas, so it applies the forum's rule that it has Claude research first. That check is one of three questions in its scope analysis. The other two ask whether the requested categories map to documents the company plausibly has, and whether any category is a fishing expedition, meaning overbroad and untethered to the claims or defenses of the underlying case.